`/setup-vertex` starts an interactive Claude Code wizard for Google Cloud's Agent Platform. It configures authentication, the project, the region, and model pins. Until `CLAUDE_CODE_USE_VERTEX=1` is set, the command menu hides this entry, so type the name in full to run it. The wizard is also reachable from the login screen for people using Google Cloud's Agent Platform for the first time.

```text
/setup-vertex
```